**Anthropic lists 286 tool use tokens for Claude Sonnet 5.5. Does that figure already cover my tool schemas?**

It does not. The per-model figure measures only the system prompt that the Claude API adds automatically to enable tool use. It excludes the tokens in your `tools` parameter (names, descriptions and schemas) and the tokens in `tool_use` and `tool_result` content blocks, which carry Claude's calls and your results. Count those separately and add them.

The figure also assumes that the request provides at least one tool. On Claude Sonnet 5.5, the 286 tokens apply when a tool is present and `tool_choice` is `auto` or `none`. A request with no `tools` at all and a tool choice of `none` uses 0 additional system prompt tokens.